**`BetaRBACRoleSource` (Claude API, beta RBAC Roles reference)**

`BetaRBACRoleSource` is a type defined in the Claude API's beta RBAC Roles reference, under the heading Beta RBAC Role Source. It is a union, meaning that a value of the type takes one of a fixed set of alternative forms. There are two of them: `BetaRBACRoleSourceBuiltIn` and `BetaRBACRoleSourceCustom`.

```
BetaRBACRoleSource = BetaRBACRoleSourceBuiltIn or BetaRBACRoleSourceCustom
```